The `ncr-writeup` skill in Anthropic's Claude for Manufacturing plugin separates the defective parts somebody found from the parts that are suspect. Its reference holds that the first quantity is almost never the second. In its example, an inspector pulls three parts for a first-article recheck and two fail, and the answer is not "2." The question to ask is what else the same cause could have reached. The skill's starting position is that "if the cause could have affected the whole run, the whole run is suspect until proven otherwise."